**Someone told me you can show Claude a running clock during a task. Where would that even be written up?**

*I'm fairly new, and I would have guessed some prompting page.*

Look on the Cost Optimization page of the Claude Platform docs. It explains how to tell a Claude model that time matters and how to show it the elapsed time:

`https://platform.claude.com/docs/en/about-claude/models/optimizing-for-cost-and-intelligence.md`

The title makes this guidance easy to miss, since the rest of the page deals with measured cost levers, cache and batch savings, cost-per-task comparisons for effort levels and models, budget controls and multi-model guidance. For measuring latency and the ways to lower it, there is a separate page called Reduce Latency.